**Badges on the staff directory**

A design consultancy on Claude Enterprise wants its internal directory to show a badge for everyone who finished a Claude Academy course. Today, people email completion screenshots to a coordinator who updates profiles by hand.

The Admin API can supply the data. Since December 21, 2026, Claude Enterprise organizations have been able to read which members took which Claude Academy courses and who completed them. The directory can award badges from the completions and also show who has taken a course without finishing it.

The endpoint takes an Enterprise Admin API key that has this scope:

```text
read:academy
```

There is one exclusion: the endpoint isn't available to organizations with HIPAA readiness enabled.